A new person trying to sign in to Claude for Government can be refused because of the domain of their email address. Besides needing a routing rule that places them in an organization, they need an address on a domain that the tenant has confirmed as its own. That list is the tenant's verified domains, shown on the Identity and access page, and a newcomer whose email domain is absent from it is turned away at sign-in.